Some of a team's work comes around again and again. In Claude Tag, that kind of recurring work can be placed on a schedule. Scheduling is one of three topics that Claude Academy's "Introduction to Claude Tag" course groups together as ways to shape how Claude works in a team's channels, alongside memory and instructions and proactivity. The lesson to look for is named "Put recurring work on a schedule".